How much of the work should fall to the student, and how much to Claude? Clinic supervisors decide that split with a pedagogy dial, which they set separately per practice area. The plugin containing the dial also manages supervisor review queues, case memos, deadline tracking, and client intake, and Anthropic says it was built within ABA Formal Op. 512. Its name is Legal Clinic.